The `$-` shell variable holds the shell's flags, and an `i` among them means the shell is interactive. Testing it lets a profile print messages without breaking the JSON output of Claude Code hooks. Wrap the `echo` statements in `~/.zshrc` or `~/.bashrc` like this:

```bash
# In ~/.zshrc or ~/.bashrc
if [[ $- == *i* ]]; then
  echo "Shell ready"
fi
```

Because Claude Code runs hooks in non-interactive shells, the condition is false there and the `echo` is skipped.